A connector review is Anthropic's check before it turns on the **Continue with Claude** dialog box, part of the signing in with Claude beta. Usually you request it when the OAuth app's status is **Active**, **Who can link** reads **Any Claude user**, and no other review is open. An earlier connector request counts as an open review. Publish an app in **Testing** for review first, and open an organization-limited app to other people.